**Finding out why Claude Code didn't load a certificate file**

To learn whether a custom CA file, client certificate, or client key was readable, search the log from a `claude --debug` session. An unreadable file leaves an entry containing `Failed to read` or `Failed to load`, along with the cause. Success looks different: `mTLS: Loaded client certificate from CLAUDE_CODE_CLIENT_CERT` for the certificate, `mTLS: Loaded client key from CLAUDE_CODE_CLIENT_KEY` for the key, and a line such as `CA certs: Appended extra certificates from NODE_EXTRA_CA_CERTS (/etc/ssl/certs/corp-ca.pem)` for the extra CA file, with its path in parentheses.